**How to rewrite type checks and null checks for Claude C# SDK v13 and Java SDK v3**

Both releases target API version `2026-10-21`, and both replace loosely typed return values. Work through the call sites in three passes.

**Pass 1: C# union discriminators.** A union class tells its variants apart with a property, usually `Type`. For `ContentBlock.Type` and `RawMessageStreamEvent.Type`, v12 returned a `JsonElement`. In v13 the property is an `ApiEnum<string, T>`, where `T` is a new enum that has one member per variant.

```csharp
// v12
bool isTool = block.Type.GetString() == "tool_use";

// v13
bool isTool = block.Type.Value() == ContentBlockType.ToolUse;
string raw = block.Type.Raw();
```

Use `Raw()` when the string itself is needed, including a string for which this SDK version has no enum member. Apply the same edit to unions that are distinguished by `Name` or `Command`, for example `BetaMemoryTool20250818Command.Command`. Leave variant classes alone, because `TextBlock.Type` and its peers are still `JsonElement`.

**Pass 2: Java getters that keep their names.** Replace `!= null` with `isPresent()`:

```java
// v2
String filename = file.filename();
if (filename != null) {}

// v3
Optional<String> filename = file.filename();
if (filename.isPresent()) {}
```

This pass covers `McpResourceFile.filename()` and `mimeType()`, `AnthropicBackend.apiKey()` and `authToken()`, `BedrockBackend.apiKey()` and `awsCredentialsProvider()`, `CredentialSource.detail()`, and `HttpRequest.body()`. `apiKey()` on `AwsBackend` and `BedrockMantleBackend` already returned an `Optional` and needs no edit.

**Pass 3: Java getters that were also renamed.** Each new method returns an `Optional`.

| Class | v2 | v3 |
| --- | --- | --- |
| `FoundryBackend` | `getResource()` | `resource()` |
| `RequestOptions` | `getResponseValidation()` | `responseValidation()` |
| `RequestOptions` | `getTimeout()` | `timeout()` |
| `RequestOptions` | `getFollowRedirects()` | `followRedirects()` |
| `RequestOptions` | `getFallbackState()` | `fallbackState()` |
| `RequestOptions` | `getOpenTelemetry()` | `openTelemetry()` |